**Anthropic's infrastructure or the member's own computer**

A Cowork task started by a member of a Claude Team or Enterprise organization can do its work either on that member's computer or on Anthropic's infrastructure. When the work stays on the computer, with code kept in an isolated virtual machine, it is called a local session. When Anthropic's infrastructure carries the task in place of the member's machine, it is called a session in the cloud.